A ski resort operator has a one-page IT standard for Claude Enterprise: how long chats are kept, whether content is redacted, whether single sign-on is enforced, which IP ranges may connect, and how long sessions last. Ines has to show that each resort's linked organization follows it, and she has been waiting a week for an administrator login.

She doesn't need the login. The Compliance API's effective organization settings endpoint is meant for attesting that retention windows, content redaction, single sign-on enforcement, the IP allowlist, and session-duration controls match a documented baseline, without administrator Console access.

With a Compliance Access Key that holds `read:compliance_org_data`, Ines calls `GET /v1/compliance/organizations/{org_uuid}/settings` for each resort and compares the returned rows, such as `data_retention_periods` and `content_redaction_enabled`, with the standard. The values are the enforced ones. A row that is absent means the organization's administrators can't control that setting.